Dozens of small jobs sit on an agency operations lead's task board, some of them code fixes and some of them documents owed to clients. She wonders whether AI could take many of them at once without the finished work landing in a pile nobody checks. Notion built something for this: agent orchestration on Claude Managed Agents, Anthropic's suite of composable APIs for building and deploying cloud-hosted agents. According to Anthropic's Notion case study, teams delegate real work, from coding to client deliverables, directly from their task boards. A team can kick off 30+ concurrent agent tasks from a single board. The results are then routed to the right people for review, so each finished item on her board would reach a colleague who can look it over.